**Chat rows have no list-price value in skill analytics**

Grouping skill usage by product produces `chat` rows whose list-price value is null:

```
GET /v1/organizations/analytics/skills?date=2026-07-01&group_by[]=product
```

The cause is that claude.ai chat usage is not attributed to skills at the request level, while Claude Code, Cowork and Office Agent usage is. Dropping the grouping does not bring chat in: an ungrouped row holds only the share from those three products, or null if there is no attributable usage. The affected field is `attributed_list_price` in Get Skill Usage, a Claude API endpoint for Claude Enterprise organizations that requires the `read:analytics` scope.